`anthropic.BetaManagedAgentsSessionStatusIdleEvent` does not always end a Claude Managed Agents stream loop in the Go SDK. Its `StopReason.Type` decides. When the value is `"requires_action"`, the session is waiting on the client, so the loop keeps streaming and answers each paused tool call at that call's own event. Any other value breaks the loop, which is labeled `events` around this case.

```go
case anthropic.BetaManagedAgentsSessionStatusIdleEvent:
    if event.StopReason.Type != "requires_action" {
        break events
    }
```